**Whole eval, logs, counts: three ways to assess a latency change**

The whole eval, the logs and a count on recorded runs each serve a different kind of Claude API latency change. The whole eval, which is the project's full quality test, is needed for anything that alters what Claude sees or writes across a task. Logs can show changes that act on the shape of traffic. A count on recorded runs can assess a limit. The route to pick is the cheapest one that can actually see the change in question.